# Lab exercise: write the text-file branch of `view`

**Goal.** Implement in Python the part of a Claude memory tool handler that answers `view` for a text file. The memory tool is client-side, so this function produces the text that goes into the `tool_result`. Path validation and directory listings are assumed to be handled elsewhere.

**Requirements.**

- The reply opens with "Here's the content of {path} with line numbers:".
- Each line gets a number, a tab, and the content. Counting begins at 1, and the number fills 6 characters, right-aligned with spaces.
- A file above 999,999 lines gets "File {path} exceeds maximum line limit of 999,999 lines." instead.
- `view_range` may be absent. When present, `[start_line, end_line]` selects that span, and an end value of `-1` runs to the final line.

**Solution.**

```python
def view_text_file(path, text, view_range=None):
    lines = text.splitlines()
    if len(lines) > 999_999:
        return f"File {path} exceeds maximum line limit of 999,999 lines."
    start, end = 1, len(lines)
    if view_range:
        start, end = view_range
        if end == -1:
            end = len(lines)
    numbered = [
        f"{n:>6}\t{lines[n - 1]}"
        for n in range(start, min(end, len(lines)) + 1)
    ]
    header = f"Here's the content of {path} with line numbers:"
    return "\n".join([header] + numbered)
```

**Why the range matters.** The tool description Claude sees says that the text view of a file longer than 16,000 characters is truncated. Handlers should therefore expect a first `view` of a long file to be followed by ranged ones, such as `[1, 10]` or `[300, -1]`. Try the function with both shapes, and confirm that line 300 is printed with the number 300.